For working with customer relationship management (CRM) data from inside Claude, the Claude marketplace on claude.com lists an entry called item. The listing names four things that a user can do with customer data directly from Claude: browse it, summarize it, update it, and analyze it. The short description attached to item says that it is for searching, analyzing, and acting on CRM data.